Amara runs recruiting at a growing architecture firm. She answers leave-policy questions from a folder of documents, arranges interviews over long email threads, and tracks past applicants in a spreadsheet. A developer colleague offers to prototype an agent with her using Anthropic's agent-sdk-workshop repository.

Among the ideas offered by the Freeform breakout, the workshop's build-your-own exercise, is an HR or people-ops agent. It draws on three components, each with its own job:

- `knowledge` for policy docs
- `schedule` for interview coordination
- `memory` for candidate history

Freeform starts with nothing selected, and its `config.py` contains commented-out stubs and an empty system prompt. The pair begin with `knowledge` and a three-sentence prompt, run `./workshop breakout freeform` from the repo root, and add `schedule` and `memory` one at a time, running after each. They write their own mock data or copy it from another breakout.